**Emphatic tool instructions on Claude Opus 4.5 and Claude Opus 4.6**

An emphatic tool instruction uses aggressive language such as "CRITICAL: You MUST use this tool when..." to push Claude toward a tool or skill. Prompts like this were written to counter undertriggering, where a model used a tool too rarely. Claude Opus 4.5 and Claude Opus 4.6 respond to the system prompt more strongly than previous models, so the same text might now make them overtrigger and use the tool or skill too often. Normal phrasing such as "Use this tool when..." fixes it.